A researcher designing a panel of checking agents plans to tell each one what the earlier ones concluded, and to let the proof's author cast a vote too. She asks whether that is sound.

The math-olympiad skill in `anthropics/claude-plugins-official` rules out both. It requires "dual context-isolation", meaning that each verifier agent is blind to two things. The first is the solver's thinking trace, already stripped in the cleaning step. The second is the other verifiers' verdicts. Each verifier thinks it is the first, so none is given social proof such as "3 agents already confirmed this". The skill also states that a solver cannot verify its own solution. Verification has to come from a different agent with fresh context.